**Q: Go SDK, beta Skills: what type do create, get and list return? `BetaSkillGetResponse` is gone.**

They return the Skill object, named `BetaSkill`. Version 1.68.0 of the Anthropic Go SDK (anthropic-sdk-go), released 2026-08-27, gave that name to the object returned by `client.Beta.Skills.New()`, `Get()` and `List()`. One type replaced three: `BetaSkillNewResponse`, `BetaSkillGetResponse` and `BetaSkillListResponse`.

Skill versions were renamed in the same release. `BetaSkillVersion` and `BetaDeletedSkillVersion` replaced the family of `BetaSkillVersion*Response` types.

Check any older use of `BetaSkill` while you migrate. Before 1.68.0 the name belonged to the container skill reference in beta Messages, and that type was renamed `BetaContainerSkill`.